**Two dated values in a Bedrock session stream request**

Two different dates appear in Anthropic's sample request for streaming a Claude Managed Agents session's events on Amazon Bedrock, and each belongs to its own header. The bare date `2026-10-21` is sent as the value of `anthropic-version`. The string `managed-agents-2026-04-01`, which names the Managed Agents beta, is sent as the value of `anthropic-beta`. Written as raw HTTP headers, they look like this:

```
anthropic-version: 2026-10-21
anthropic-beta: managed-agents-2026-04-01
```

The endpoint receiving them is Stream Events, `GET /anthropic/v1/sessions/{session_id}/events/stream`, which marks each of the two headers as optional.